**An attach takes time to take effect**

An attach, the Admin API workspace update that links a customer-owned Google Cloud Storage bucket under Enterprise Frontier Safeguards (beta), doesn't take effect right away. Confirm that objects arrive in the bucket before sending traffic that you need stored there. After new objects appear, wait 10 more minutes, because Anthropic's servers don't all pick up the change at once. Use test requests with no sensitive data for the check.